**Does a self-hosted Claude Managed Agents server need a special client library, or a different command-line tool?**

Neither. Your server, meaning the Managed Agents service as you run it with its own database, has the same API as the service that Anthropic hosts. For that reason the SDK and the `ant` CLI both work against your server, and the rest of the Managed Agents documentation applies to it too.

An identical API doesn't mean an identical feature set, though. Some features exist only on the hosted service. Check the list of differences from the hosted service before you decide to self-host, and confirm that the features your application depends on are available on your own server.